Teams that keep agent skills in version control alongside their code can have Claude Managed Agents (beta) pick them up without a separate loading step. When a session mounts the repository as a `github_repository` resource, any skills it finds are loaded. Timing matters: the scan happens once, against whatever was checked out when the session began, so a skill added later in that same session is not discovered. The location scanned is the `.claude/skills` directory at the repository's root.